**A name clash introduced mid-chat**

An airport shuttle dispatcher adds a tool partway through a chat that tells drivers to hold, and names it `wait`. Conversations with delayed results then fail on the Claude Messages API. The `tool_addition` block defined a custom tool that replaced the wait tool of async tools.

1. Rename the custom tool in every block that defines it and in its earlier calls, or remove the block if Claude never called it. Until then, a reference to `wait` doesn't restore the wait tool.
2. If a `tool_removal` block also withdrew the wait tool, add it back.
3. On a message thread, replay the conversation in a new create request.

The fix edits a `system` message. If that message was already sent, the edit invalidates the prompt cache from that point and can fail the prefix check for later thinking blocks.